**Thinking blocks on two Sonnet versions: what comes in and what goes out**

Thinking blocks hold a model's reasoning, and their compatibility changes in both directions between Sonnet versions. On the incoming side, Claude Sonnet 5.6 is broader, because it reads blocks from Claude Opus 5.5 and Claude Opus 5 that Claude Sonnet 5.5 can't read. On the outgoing side it is narrower. Blocks written by Claude Sonnet 5.5 carry over to several other models, while those written by Claude Sonnet 5.6 carry over to Claude Opus 5.6 alone.